**Fast mode only, per model, one week. Curl?**

The legacy Usage and Cost API exposes Claude's fast mode as the `speed` dimension of its usage report, meant for monitoring standard versus fast mode usage. Filter with `speeds[]=fast`, split with `group_by[]=model`, and ask for daily buckets:

```bash
curl "https://api.anthropic.com/v1/organizations/usage_report/messages?\
starting_at=2026-02-01T00:00:00Z&\
ending_at=2026-02-08T00:00:00Z&\
speeds[]=fast&\
group_by[]=model&\
bucket_width=1d" \
  -H "anthropic-version: 2026-10-21" \
  -H "x-api-key: $ANTHROPIC_ADMIN_KEY"
```

This returns fast mode usage for the week starting February 1, 2026, day by day and model by model. The call needs Admin API credentials, such as a Console Admin API key, and is supported for Claude Console organizations. Anyone starting a new integration should use the beta Usage and Cost Analytics API instead.